Walter builds a research agent for an agricultural consultancy, and its conversations grow long. He uses context management on them, and when he counts tokens he wants to know how large the input was before that management was applied.

The Claude API's beta Messages API counts the tokens in a Message through `POST /v1/messages/count_tokens`. Among the API's types is `BetaCountTokensContextManagementResponse`, an object with the field `original_input_tokens`. The field is a number, and it gives the original token count before context management was applied. With an illustrative value, the object looks like this:

```json
{ "original_input_tokens": 48000 }
```

This is the figure Walter wants for his "before" column. He should read `original_input_tokens` as the size of the input in its original state, and not as the size left once context management has been applied.